$500, $1,000 and $200,000 USD are the amounts at which Claude API spending tops out for a calendar month. The $500 figure belongs to the Start tier, $1,000 to the Build tier and $200,000 to the Scale tier, and each is called that tier's monthly spend cap. An organization with no such cap, whose limits are instead arranged with its account team, is on the Custom tier.